**Reaching one outside folder while reads or writes are blocked**

One folder outside your project needs to remain available to Claude's file tools, but Claude Code is configured to refuse outside paths. Leave the block on and make that folder a working directory, for example by launching with `claude --add-dir <path>`; it then no longer counts as outside. The approach works for both keys that impose such a block when `true`: `permissions.blockReadsOutsideWorkingDirectories` for reads, and `permissions.blockWritesOutsideWorkingDirectories`, which covers writes and needs v2.1.314 or later.